`IActiveVideoRenderElement` is the video element in the Zoom Meeting SDK for Windows that auto-follows the current speaker. It is created on a video container with the type `VideoRenderElement_ACTIVE` and obtained through a `dynamic_cast`. `SetPos` positions it, `Show()` displays it, and `Start()` begins auto-tracking the active speaker. The Zoom plugin's Custom UI example in Anthropic's knowledge-work-plugins repository does it like this:

```cpp
IVideoRenderElement* pElement = nullptr;
err = pVideoContainer->CreateVideoElement(&pElement, VideoRenderElement_ACTIVE);

IActiveVideoRenderElement* pActive = dynamic_cast<IActiveVideoRenderElement*>(pElement);
RECT activeRect = { 0, 0, windowWidth, (int)(windowHeight * 0.7) };
pActive->SetPos(activeRect);
pActive->Show();
pActive->Start();  // Begin auto-tracking active speaker
```